`inferenceAnthropicApiKey` is a string key in the managed configuration of Claude Desktop on 3P, labeled "Claude API key" in the app. It holds the key for the Claude API and has been supported since version 1.8089.0. The Admin Console does not offer it. To sign in with a browser or to use a helper script in place of a key, change the Credential kind setting, `inferenceCredentialKind`.